**I'm new to this. What does an observability platform do for an agent, and who uses it?**

It stores and shows transcripts. Each agent run produces one, covering every tool call, what came back, and what the agent decided next. In Anthropic's article "Don't let infrastructure slow down your agent build", the platform provides a schema for processing those transcripts and writes them to durable, searchable storage, alongside the test case or real-data ID and the versions of everything that produced them. Without it, you can't explain an eval or production failure, so you can't fix it. Experts also review the agent's work there. In the article's invoice example, engineers can't judge whether an exception was resolved correctly, and experts won't read raw JSON.